**Keeping your application out of the tool-call path in Claude Managed Agents**

Suppose an agent must call a SaaS API such as GitHub many times, and you don't want each request to pass through your application. Claude Managed Agents handles this by having the agent issue the call from within the sandbox while Anthropic acts as the proxy to the external server; once the reply arrives, the agent continues its work. The feature that provides this behavior is the MCP toolset, named for the Model Context Protocol, and in this situation it is preferred to custom tools.